**Can I change the OAuth callback for the MCP Inspector CLI to my machine's LAN address? There must be a force flag.**

You can change the URL, but not to a LAN address, and no flag overrides that rule. For the MCP Inspector CLI and TUI, set the callback with the `--callback-url` flag or the `MCP_OAUTH_CALLBACK_URL` environment variable. The host has to be loopback: `localhost`, an address in `127.0.0.0/8`, or `[::1]`. Any other host is rejected with an error, because the listener receives the authorization code over plaintext `http`. Picking another loopback port is fine:

```
MCP_OAUTH_CALLBACK_URL=http://127.0.0.1:7001/oauth/callback
```

If you wanted a LAN address because your browser is on another machine, forward the callback port to that machine instead.